**Q: How did Stripe tell its engineers to think about an AI coding assistant?**

As a talented newcomer who needs to be brought up to speed. Anthropic's customer case study on Stripe's Claude Code deployment quotes the mental model that the developer infrastructure team developed: think of AI as a "new, capable engineer that knows all the programming languages but lacks business context, doesn't understand your codebase, and doesn't know the Stripe way of doing things." The framing changed how engineers prompted their assistants. They stopped expecting magic and learned to supply context in three ways: pointing to documentation, showing example code, and explaining architectural patterns.